**Structured outputs format changes and the prompt cache**

The structured outputs format on the Claude API is the schema-defined shape enforced on a response. Changing it in the middle of a conversation invalidates the prompt cache, the stored prompt prefix that later requests reuse. Uncached input tokens add to the time to first token, so a latency-sensitive conversation should keep one format from start to finish.